**I'm reorganizing our Google Cloud projects and want Claude's safeguards data in a fresh bucket. Anything to do before I start?**

Yes: talk to your Anthropic account team first. When your organization uses Google Cloud Storage as customer-owned storage for Enterprise Frontier Safeguards (EFS, in beta), that conversation comes before a move to a new bucket. The reason is that Anthropic limits the number of buckets. Put the account team at the start of your reorganization plan, ahead of moving any workspace over to the new Google Cloud Storage bucket.